**Under SEP-1686, what does a client actually see from a server with task support compared with one without it?**

The difference is one notification. SEP-1686, the Model Context Protocol (MCP) proposal created 2025-10-20, defined tasks as requests whose state and results a client can query later. In that design, a server that supports tasks sends `notifications/tasks/created`, and this signal lets the client begin polling for results. A server lacking task support never sends `notifications/tasks/created`, so the client takes the ordinary response to its original request. The description applies to the design as accepted: the proposal is preserved as a record of the experimental feature in the `2025-11-25` specification, and the current specification governs present behavior.